# Annotated TypeScript: downloading one remote session transcript

This function uses plain `fetch` to collect every message of a remote (cloud) session from the Compliance API, for uses such as eDiscovery or data loss prevention review. It works for Claude Enterprise organizations, with a Compliance Access Key that has the `read:compliance_user_data` scope.

```typescript
async function downloadTranscript(sessionId: string) {
  const messages: unknown[] = [];
  let page: string | null = null;
  do {
    const url = new URL(
      `https://api.anthropic.com/v1/compliance/apps/sessions/remote/${sessionId}/messages`
    );
    url.searchParams.set("limit", "1000");               // (1)
    url.searchParams.set("tool_use_input_max_bytes", "-1"); // (2)
    url.searchParams.set("tool_result_max_bytes", "-1");
    if (page !== null) url.searchParams.set("page", page);

    const res = await fetch(url, {
      headers: {
        "x-api-key": process.env.ANTHROPIC_COMPLIANCE_ACCESS_KEY!, // (3)
        "anthropic-version": "2026-10-21",
      },
    });
    if (!res.ok) throw new Error(`HTTP ${res.status}`);
    const body = await res.json();
    messages.push(...body.data);                          // (4)
    page = body.next_page;
  } while (page !== null);                                // (5)
  return messages;
}

await downloadTranscript("cse_01WpQrStUvXyZaBcDeFgHjK6");
```

1. The maximum `limit` is 1,000. Without the parameter, a page holds up to 100 messages.
2. Both caps default to 10,000 bytes per tool block. The value `-1` selects the server maximum, about 1 MiB for each string, while `0` is rejected with 400 Bad Request. A `tool_use` input that still arrives cut off is not valid JSON, so parse only untruncated inputs.
3. An Admin API key (`sk-ant-admin01-...`) here produces 403 Forbidden.
4. Messages are appended as received, oldest first. Adding `order=desc` reverses the direction. The function never sorts on `created_at`, because those commit timestamps can tie or slightly invert between consecutive messages.
5. The loop tests `next_page`, not the page length. A response that reaches its size limit ends the page early, so a short page can still have a successor. The remote session list endpoint paginates with the same `page` and `next_page` scheme.